Before changing how Claude responds in a busy staff channel, a retail chain's Slack administrator has two questions: what happens when the channel has nothing saved, and whether a saved choice can be removed later. The Anthropic Terraform provider's documentation for `anthropic_beta_claude_tag_slack_workspace` covers both under `reply_mode`, the setting for how Claude takes part in a channel.

A null `reply_mode` on a channel means the channel stores none yet. Claude then follows the reply mode chosen in Slack, if one was, and otherwise `automatic`. A stored reply mode can be changed but never cleared. Once the channel stores one, the administrator can switch it to another mode but cannot return it to null. The nested attributes of `reply_mode` are `always_awake`, `automatic`, `mention_only` and `thread`.